It is late on Friday, and Kwame is halfway through migrating a nonprofit's donor database. On Monday either he or a different AI agent will pick it up, and he does not want that session to start by guessing which tables are done.

The checkpoint skill in the XMemo plugin for Claude handles this. XMemo is a user-owned memory that Claude shares with the user's other AI tools. The skill saves one verified XMemo working checkpoint for the current project right away, so the next session or agent can continue from an exact next action. One condition matters: the new checkpoint replaces the previous one. Kwame's Friday save takes the place of the checkpoint he made on Wednesday, leaving a single one for the project. He asks Claude to checkpoint the migration before stopping, and Monday's work has a defined step to start from.